The built-in association type IDs for HubSpot tickets are directional numbers, one for each way a ticket can be linked to another CRM record. Ticket → contact is 16 and contact → ticket is 15. Ticket → company is 339, or 26 for the primary variant, and company → ticket is 340, or 25 for primary. Ticket → deal is 28 and deal → ticket is 27. When in doubt, the HubSpot plugin's API reference in `anthropics/claude-tag-plugins` says to discover the IDs live from the v4 labels endpoint:

```
GET /crm/v4/associations/{from}/{to}/labels
```